`canceling` is the `processing_status` value that a batch in Claude's Message Batches API has immediately after a cancel call. It is a transitional state: the final status of a canceled batch is `ended`. To wait for cancellation to be finalized, use the polling loop that also serves for normal completion, shown here in Python:

```python
import time
import anthropic

client = anthropic.Anthropic()
MESSAGE_BATCH_ID = "msgbatch_01HkcTjaV5uDC8jWR4ZsDV8d"

while True:
    message_batch = client.messages.batches.retrieve(MESSAGE_BATCH_ID)
    if message_batch.processing_status == "ended":
        break
    time.sleep(60)
```